Reviewing a junior colleague's Zoom sign-in code for a music school's lesson portal, Daniel asks what should happen once Zoom answers, whether things go well or badly.

The callback example in the Zoom plugin's PKCE guide, from Anthropic's knowledge-work-plugins repository, handles both outcomes. In PKCE (Proof Key for Code Exchange), the app keeps a random secret, the `code_verifier`, until it trades the authorization code for tokens. After a successful exchange, the example reads `access_token` and `refresh_token` from the response, saves them, and then cleans up the verifier, which has served its purpose:

```javascript
const { access_token, refresh_token } = response.data;
await saveTokens({ access_token, refresh_token });
delete req.session.pkce_verifier;
res.send('Authorization successful!');
```

When the exchange fails, the `catch` block returns HTTP 500:

```javascript
res.status(500).send('Token exchange failed');
```